**Q: Can Claude look things up online through the API, and can I keep it on sites I pick?**

Yes to both. Claude Platform has two server tools for this. The web search tool lets Claude search the web for current information. The web fetch tool retrieves the full content of web pages and PDF documents at given URLs.

To control where they go, use web domain restrictions, which are lists of allowed or blocked domains that determine which sites the two tools can reach. Each tool also offers dynamic filtering: Claude writes and runs code that filters the search results or fetched content before that material reaches the context window.